The 90-day rule governs any certificate authority (CA) that you supply, with its key, to a Claude Enterprise MCP tunnel. The setup component gives every server certificate it issues a lifetime of 90 days, so it refuses a CA whose expiry comes sooner. That number also limits reversals: after a replacement, you can return to your old CA only while it is active and has more than 90 days remaining.